Greater goal clarity, higher productivity and shorter decision-making time for executives were the outcomes reported in one of Anthropic's customer stories. The first two were described as increases the AI features produced, while the reduction in executives' decision time was something the features helped bring about. The features in question were those that Asana built by integrating Claude into its work management platform.